A café manager in Chicago has heard that people build small tools with Claude. He has no account and can't program, and he'd like to look around before signing up for anything.

He can open claude.ai/explore, Claude's public Explore page, and browse it without logging in. The page shows artifacts, which are things people make by describing them to Claude, such as dashboards and calculators.

An account only becomes necessary when he wants a version of his own. If an artifact gives him an idea, he chooses "Make your own" and describes what he'd change. That step requires a Claude account, but it doesn't require coding. Explore launched in beta on web and desktop in December 2026, and the public page isn't available in the EU or UK.